A team that monitors wind turbines is porting its live dashboard backend from Python to Go. The porter capitalizes each method name as she goes, and most lines translate cleanly. The line that follows a session's activity in real time refuses to compile.

Her backend uses Claude Managed Agents (beta), where a session's events can be read as a stream. Python and TypeScript call this `client.beta.sessions.events.stream`. The Go SDK does not name it `Stream`. Its method is `StreamEvents`, reached as `client.Beta.Sessions.Events.StreamEvents`.

The same name applies to events on session threads: Python's `client.beta.sessions.threads.events.stream` becomes `client.Beta.Sessions.Threads.Events.StreamEvents` in Go. The neighboring event methods do translate by capitalization, so `list` becomes `List` and `send` becomes `Send` on `client.Beta.Sessions.Events`.